**A row came back `probable_standard` from data-consolidate in Claude for Manufacturing. Where's the evidence? And what's `recorded`?**

Look in the `confidence_reason` field. The skill's backflush check marks an operation actuals row `probable_standard` when its hours look posted from the routing's standard rather than measured, and `confidence_reason` carries the figures behind that mark: which work orders were involved, the per-unit values, and the percentage apart. The mark comes from one of two comparisons: run hours per unit within 1% of the routing's run standard, or within about 1% of another closed work order for the same part and operation. Every actuals row that is not marked `probable_standard` is marked `recorded`.